**The `inbound/` Folder in the Litigation Counsel Plugin**

The litigation-legal plugin, titled the Litigation Counsel Plugin, is part of Anthropic's GitHub repository anthropics/claude-for-legal. It supports in-house counsel who manage a portfolio of matters. Its `inbound/` folder holds the triage and response work for legal correspondence that reaches the company from outside. Five kinds of item are named: demand letters received, subpoenas served on the company, regulator inquiries, preservation demands, and cease-and-desist letters aimed at the company.

Two neighboring folders serve different purposes. `demand-letters/` holds outbound demands, and `matters/` holds the tracked portfolio. Inbound items are kept apart from both because they follow a workflow of their own: read the item, triage it, decide what to do, and then either respond or escalate it to a matter. Not everything that arrives becomes a tracked matter.

Every item receives its own subfolder, `inbound/[slug]/`, where the slug is a short name for the item. The subfolder can contain these files:

```
inbound/[slug]/incoming.pdf
inbound/[slug]/triage.md
inbound/[slug]/response-v1.docx
```

The first is the original correspondence, which may instead be an .eml or .docx file, or a link or pointer. The second is the analysis, covering scope, merit, options and a recommendation. The third is a drafted response, present only if the company responds, with v2 and v3 following as the draft is iterated.

Command coverage does not yet extend to regulator inquiries. They belong in `inbound/`, but the folder's README marks them as a future skill and gives no triage command for them. As with all of the plugin's outputs, the triage and any response are drafts for attorney review and are not legal conclusions.